**False alarms from requiring an empty `input_transformations` array**

A session that switches Claude models can be correct and still produce entries in `input_transformations`, the response array that reports dropped or invalid thinking blocks when the request carries the beta header `thinking-binding-controls-2026-08-01`. After a switch, reasons of `model_binding_mismatch` or `organization_binding_mismatch` are expected, so a test demanding zero entries fails for no fault of your code. A test of preserved thinking on the Claude API, with `claude-sonnet-5-6` for instance, should look at each entry's reason. Fail it only when the reason says that content before a block changed, which is `prefix_binding_mismatch`.